After switching a materials-sourcing agent to its cheapest setting, a furniture maker's developer sees fast replies that miss important details. Going back to the old slow behavior isn't the only option. A middle path is to keep Claude Opus 5.5 at `medium` effort, its default, and add two prompt changes: a sentence at the end of the task saying that time matters, and an elapsed-time clock like `[elapsed 252s]` before every request.

Anthropic compared that setup with a single Claude Opus 5.5 agent at `low` effort on the Claude API. The `medium` agent with both changes scored 9.2 points higher on DRACO, a deep-research benchmark. It scored 2.5 points higher on Humanity's Last Exam (HLE) and 11.0 points higher on a set of research-level physics problems. The cost of that quality was speed: the typical task took 1.2 to 3.2 times as long as at `low`.